A second-year student in a family law clinic has a new client coming in and, afterward, needs to send a note confirming the next appointment in words the client will easily follow. Two commands in Anthropic's claude-for-legal legal-clinic plugin cover these jobs. The first walks the student through an intake built for the practice area of the case, with red-flag spotting and conflict checks along the way:

```
/legal-clinic:client-intake
```

The second drafts a letter to the client in plain language at a 6th-grade reading level. An appointment confirmation or a status update are the examples the plugin gives:

```
/legal-clinic:client-letter
```

The letter is a draft. The student edits it, and the supervising attorney approves it.